**The GitLab connection test fails at "Reach host"**

Messages such as "The hostname couldn't be resolved," "The connection was refused," or "GitLab didn't respond in time" can appear while testing a GitLab connection for a Claude Team or Enterprise plugin marketplace. Confirm that Anthropic's outbound IP addresses pass the firewall and that the server answers over HTTPS from the public internet. A missing or incorrect CA certificate is the usual cause of "A secure connection couldn't be established." These checks also cover a generic error when adding a marketplace on a self-managed GitLab instance.